**Leaving the last permission decision to a `PermissionRequest` hook**

A TypeScript app built on the Claude Agent SDK can be configured so that tool calls still unresolved at the last permission step never go to `canUseTool`. Instead, a `PermissionRequest` hook may settle them, and any call the hook leaves undecided is denied. On Claude Code v2.1.259 or later, the setting that produces this behavior is `permissionPrompts: 'none'`.